**One helper function, two different outcomes**

The backend of a car-wash loyalty agent reuses a single helper to save key settings, always sending "headers on" and nothing more. New keys end up restricted to headers, but older keys still get inserted into request bodies.

The setting is `injection_location` on a Claude Managed Agents (beta) `environment_variable` vault credential. Its booleans `header` and `body` decide where the real secret replaces the sandbox's placeholder, and a partial object is read differently by each operation.

On create, a field omitted inside the object defaults to `false`, so `{"header": true}` yields a header-only credential. On update, fields merge individually, so the same object leaves `body` untouched. To narrow the older keys, update them with `{"body": false}`, which disables body substitution and keeps `header` as it was. If `header` is off too, that update returns a 400, because one location must stay enabled.